New Claude Code conversations in VS Code can keep opening in Manual, where Claude asks before most edits and shell commands, even though `permissions.defaultMode` names another permission mode. One cause is that `claudeCode.claudeProcessWrapper` is set. In that case the extension disregards both `permissions.defaultMode` and the built-in default. Two ways remain to get a different starting mode: give `claudeCode.initialPermissionMode` a value in VS Code user or remote settings, or pick Accept edits or Auto from the mode indicator at the bottom of the prompt box.